**How Claude usage is assigned to projects**

Reports by project in the Usage and Cost Analytics API (beta, header `analytics-usage-cost-2026-08-24`) place usage either in a project's rows or in the rows with no project. The placement depends first on whether the usage had a project at the moment it occurred.

If it did, the assignment is permanent, and the usage remains in that project.

Two kinds of usage can occur without a project. The first comes from some sessions, for example a Cowork session started on claude.ai, or a chat in Chat and Cowork unified, the experience that brings Cowork's features into claude.ai chat. The second is usage that a session produced before it was added to a project.

For this unassigned usage, December 15, 2026 (UTC) is the dividing date. Unassigned usage from that date onward stays in the rows with no project. Earlier unassigned usage can appear under the project that its session belonged to when the data was last calculated. That listing happens only for a project whose ID begins with `claude_proj_`. With any other ID, the usage is reported without a project.

The earlier usage is also not fixed in place, because the split by project for a past month can be recalculated. Three moves are possible: into a project for the first time, from one project to a different one, or into the rows with no project. A move affects reports by project tag as well. The moved usage takes the tag value that its new project held at the time the usage occurred, which can differ from the value that the project holds today.